Teams that host their own Managed Agents environments need a way to drive the work queue and to keep an eye on it. The Anthropic CLI, `ant`, covers both needs from a shell with two beta resources, and it sends the required `anthropic-beta` header for them automatically. One resource is `beta:worker`, whose actions are `poll` and `run`. The other is `beta:environments:work`, a subresource of environments, whose actions are `stats` and `stop`.

```sh
ant beta:worker poll --help
ant beta:environments:work stats --help
```